**Q: Which action in the Claude API's beta computer toolset handles dragging something from one spot to another, and how are the two ends named?**

That is `left_click_drag`. The action clicks and drags the cursor from `start_coordinate` to `coordinate`, so `start_coordinate` is where the drag begins and `coordinate` is where it ends. In the Claude API beta Messages reference, the call is a `BetaComputerLeftClickDragToolUseBlock`, which has `type: "tool_use"`, `name: "left_click_drag"` and `toolset_name: "computer"`, and its `input` has the type `BetaComputerLeftClickDragInput`. The action's config overrides are held in a separate object, `BetaComputerLeftClickDragConfig`.